The `supplier-escape-to-alternate-source` skill in Claude for Manufacturing has a hard stop at step 4, the step that builds the request for quote (RFQ) package for an alternate source through `supplier-quote-request`. It triggers when the drawing revision in the document library disagrees with the revision in the ERP, the plant's business system. The skill describes sending the wrong revision as "the classic expensive error this exists to prevent."